**Q: We're thinking about bringing on a contractor, and my guess is that the employment-legal worker-classification skill only cares about how we pay her when it looks at the money side. True?**

Pay is only the first of five economics questions. The skill, from Anthropic's employment-legal plugin, does ask whether payment will be hourly, daily or a fixed project fee. It then asks whether the company provides equipment, tools or software or the worker uses her own, and whether she works for other companies or the engagement is exclusive.

Financial risk comes next: whether she can profit beyond the fee or lose money on the engagement. Finally, the intake asks if she has her own business entity, with an LLC, an S-corp and a sole proprietor listed as examples.